**Getting a long, messy document ready for Claude**

Picture a lengthy report in which some pages lie sideways and parts are hard to read. Turning those pages upright and making the text clear and legible both help results with Claude. So does choosing standard fonts. If the file is too large to handle at once, break it into chunks; large PDFs can fail before the page limit, even through the Files API. These steps are among the performance best practices for PDF support in the Claude API.